"Our Zoom connection is broken" is all that a support lead at a tutoring company hears from a junior developer. Before anyone guesses at a fix, he needs to know what to ask.

The rest-api skill of the partner-built Zoom plugin, in Anthropic's knowledge-work-plugins repository, keeps a checklist of fast routing questions to ask first about a Zoom REST API problem. Three of them establish the shape of the integration:

1. Which app type is it: Server-to-Server OAuth, or User OAuth (`authorization_code` / PKCE)?
2. Which endpoints does it target: meetings, webinars, recordings, users, reports, or team chat?
3. Who is it acting as: is this account-level automation, or per-user actions?

The app type matters early because the same checklist names the wrong OAuth app type for the use case as a common cause of the "Invalid access token" error.